Mei, a backend developer at a startup that uses Claude Console, tries to cap the spending of a single teammate from her Terraform files. The apply comes back with a 400 error, and she can't see a typo.

The cause is the kind of organization she has. In the `anthropic_beta_spend_limit` resource of the Anthropic Terraform provider (public beta), the required `scope` argument says what the limit applies to, and the allowed choices depend on the organization. Claude Enterprise organizations set `user` limits. Claude Console organizations set `organization` and `workspace` limits. Any other combination returns 400, and a `user` limit in a Console organization is such a combination.

Mei's options are therefore a cap on the whole organization or on a workspace. Setting `organization` and `workspace` limits through the API is in an early access preview, so she first requests access by contacting her Anthropic account team.